Following a `user.interrupt`, the state of dynamic workflow runs in a Claude Managed Agents (beta) session is uncertain. The runs might pause or might keep running, and their events might not reveal which has happened. Pausing does not necessarily freeze the clock either: a paused run's lifetime might continue to pass. A run left paused after the interrupt can therefore end with `timeout_error`.